**`/gateway-sign-in/callback` for Workforce Identity admins**

The redirect address that ends in `/gateway-sign-in/callback` has to be registered with the organization's identity provider by Workforce Identity admins. Claude Code 2.1.345 (December 10, 2026) introduced this requirement, and the order mattered: registration had to happen before people updated. Without it, those people could not sign in.